Aisha's script emails a daily research brief to her marketing team. It collects every streamed piece from the agent and tries to stitch the final answer together, though she only needs the finished text.

With the server from the Claude Cookbook notebook "Hosting your agent" (May 22, 2026), she can read one field instead. The last message of a run is a Claude Agent SDK `ResultMessage`, identified by `"type": "ResultMessage"` in its JSON. In the notebook's output, its `result` field contained the agent's whole final answer, the same conversation summary that had just been streamed as an `AssistantMessage`.

The neighbouring `structured_output` field was `null` for that reply, which was plain text. Aisha's script can therefore skip the intermediate messages, wait for the `ResultMessage`, and put `result` in the email body rather than looking in `structured_output`.